During a code review, a security analyst reads a pull request that adds a bot identity to his team's Anthropic organization through Terraform. The block contains a name and nothing else, and he wonders where the bot's access is granted.

```terraform
resource "anthropic_service_account" "example_service_account" {
  name = "ci-deploy-bot"
}
```

In the Anthropic Terraform provider, which is in public beta, the `anthropic_service_account` resource represents a service account, a named non-human identity. The provider's documentation puts it this way: "A service account is a pure identity: name + org. Authorization lives on whatever references it (federation rules)." The block he is reviewing establishes who the bot is and which organization it belongs to. To review authorization, he has to look at the federation rules that reference this service account.